**Q: My telemetry dashboard reads `last_error` directly under `delivery_health` using the Rust SDK's beta resource, and it broke on upgrade. Where did it go?**

It moved one level down. As a breaking change, version 0.2.0 of the Anthropic SDK for Rust (2026-12-16) removed deprecated fields from beta telemetry destinations. Read `last_error`, `last_error_at` and `last_success_at` under `delivery_health.traces` instead of directly under `delivery_health`. If you also delete destinations, note that `BetaDeletedTelemetryDestination` got `telemetry_destination_id` in place of `id`. The beta resource stopped sending a beta value by default and took on the same fields as the generally available API. That release also added support for telemetry destinations outside beta.